Advolve's advertising platform, which uses Claude as its central orchestrator, is the subject of a performance claim by co-founder João Sobreira. “Our platform achieves human-level ROAS when managing multi-million dollar budgets in under 30 days,” he said in Anthropic's case study. ROAS stands for return on ad spend. The statement is Sobreira's own description of the platform's results.